Code intelligence on the level of a full IDE (integrated development environment), delivered inside Claude Code for TypeScript and JavaScript work, is what one claude.com marketplace listing claims for its plugin. By that listing's account, a language server integration supplies the same features a developer would expect from such an IDE. The plugin making this offer is TypeScript LSP.